**Connectors directory: adding a connector for another service**

The Connectors directory, at https://claude.ai/customize/connectors in claude.ai, is where you find a connector for a service and connect it to Claude. A connector is an integration that links Claude with an outside service. Gmail is one entry in the directory, and the same directory is the place to look for services other than Gmail. The guide titled "Add a connector from the directory" covers finding such a connector and connecting it.